**Why a new Claude batch might be rejected**

Some organizations find that the Claude API refuses to accept new batches. This happens under Enterprise Frontier Safeguards zero data retention (EFS ZDR, a beta arrangement) or when Anthropic Human Review is off. An accepted batch is still not covered by Legacy ZDR, EFS ZDR or HIPAA readiness, since asynchronous work has to be stored and is kept for 29 days. The feature with these limits is batch processing, served at `/v1/messages/batches`.